"First describe every data point you see in the document" is a prompt instruction that the Claude Cookbook suggests for very complicated charts and graphs. It asks Claude to write out the chart's contents before tackling the actual question. According to the recipe on charts, graphs and slide decks (March 3, 2024), whose code uses `claude-sonnet-5-5` on the Claude API, this elicits improvements similar to those of traditional chain-of-thought prompting, the technique of having a model work through intermediate steps before giving its answer.